Structuring a TouchDesigner project, or creating the elements known as COMPs, raises questions of component design. Those questions include modularity, parent shortcuts, custom parameters, extensions and baseCOMPs. The TouchDesigner plugin in the Claude plugin marketplace gathers all five topics into a single skill intended for those two occasions, and the name of that skill is `td-comp-architecture`.